**Matching untagged usage and mixing tag conditions**

Usage that lacks a value for a tag key can be found in a Claude API cost report by sending that key with an empty value. The request below returns usage whose `cost_code` is CC4410 or missing, because entries for the same key are alternatives (OR). A second key would have to match as well (AND). The cap is 20 values in total per request. These rules govern `tags` on the beta Get Cost By Dimension endpoint, a URL filter that may show in request logs. Parent-organization keys, organizations unable to use these tags, and organizations with HIPAA readiness enabled get a 400.

```http
GET /v1/organizations/analytics/cost?starting_at=2026-09-01T00:00:00Z&tags[claude_project][cost_code][]=CC4410&tags[claude_project][cost_code][]=
anthropic-beta: analytics-usage-cost-2026-08-24
```